**I put `CLAUDE_CODE_PROJECT_DIR_NAME` in the `env` block of my `settings.json`, but Claude Code still names the transcript folder after my working directory. What did I miss?**

Two conditions apply, and the settings file breaks one of them. Claude Code reads `CLAUDE_CODE_PROJECT_DIR_NAME` only from the environment that you start `claude` from, never from a settings file's `env` block. It also ignores the variable unless `CLAUDE_CONFIG_DIR` is set. Supply both at launch:

```bash
CLAUDE_CONFIG_DIR=/srv/tenant-a CLAUDE_CODE_PROJECT_DIR_NAME=work claude
```

With both in place, the value becomes the directory name under `projects/` where the session's transcripts and auto memory are stored, replacing the name derived from the working directory path. Check your version too, since the variable requires Claude Code v2.1.234 or later.